**Plenty of our people are active in Claude Enterprise, but each one only chats a little. Do they need more reminders?**

Look at fit first. What you're describing is low chats per active member, a depth signal that shows how much each active member relies on Claude. These members are already counted as active, so the place to investigate is whether Claude matches how they work. Ask whether the group's surfaces (the places where they use Claude) and connectors (the links between Claude and your organization's tools) match their workflows. Avoid pushing the chat count up as a goal, because once a diagnostic becomes a quota, members optimize for the number instead of the work.